# Briefing: Moving Zoom Report Data into BI Tools

The Zoom plugin for Claude, found at `partner-built/zoom-plugin` in the GitHub repository `anthropics/knowledge-work-plugins`, includes a use-case guide named Usage Reporting & Analytics. The guide covers Zoom's reporting APIs, and part of it deals with getting report data into business intelligence (BI) tools.

**Three export patterns.** The guide gives JavaScript examples for three approaches. The first writes meetings to a CSV file. The second sends JSON records to a data warehouse. The third is a scheduled job that runs the warehouse export once a day.

**The schedule.** The daily job uses the `node-cron` package with the expression `'0 1 * * *'`, which the code comment describes as 1 AM daily. Each run works out yesterday's date with `toISOString().split('T')[0]` and passes that one date as both `from` and `to`, so a run covers a single day.

**How long Zoom data stays available.** The guide's data retention notes list three periods:

| Data | Availability stated in the guide |
|---|---|
| Meeting and webinar reports | 12 months |
| Participant reports | 1 month after the meeting ends |
| QSS (Quality of Service) data | 30 days |

The periods differ widely. Meeting and webinar reports last a year according to the guide, while participant reports and QSS data are available for roughly a month. The participant period is counted from the end of the meeting.